**Avoiding OpenID Connect redirect URI conflicts in MCP clients**

OpenID Connect redirect URI conflicts were the problem that SEP-837 addressed in the Model Context Protocol (MCP) specification revision of 2026-07-28. The rule applies to clients using Dynamic Client Registration, a mechanism that was deprecated in that revision but remains for backwards compatibility with authorization servers lacking Client ID Metadata Document support. Such clients were required to specify an appropriate `application_type` when registering.